The `financial-statements` skill belongs to the finance plugin in Anthropic's `knowledge-work-plugins` repository on GitHub. It generates three kinds of financial statement: the income statement, the balance sheet and the cash flow statement, with period-over-period comparison and variance analysis. The skill carries a warning: it assists with financial statement workflows but does not provide financial advice, and qualified financial professionals should review all statements before they are used in reporting or filings.